**Four mistaken beliefs about outcomes in Claude Managed Agents**

An outcome pairs a task description with a rubric. The agent iterates on the task, and a separate grader reports a `result` in a `span.outcome_evaluation_end` event. Outcomes are in beta on every model and need the `managed-agents-2026-04-01` header.

**Belief: `failed` means the work was not good enough yet.** The value that sends the agent into another iteration cycle is `needs_revision`. `failed` is returned when the rubric does not apply to the deliverables. One cause is a description and a rubric that contradict each other, such as a description asking for a slide deck beside a rubric that demands a single .xlsx file. The session then goes `idle`.

**Belief: an idle session has met its rubric.** Three results lead to `idle`, and only `satisfied` is a pass. The others are `failed` and `max_iterations_reached`. In the latter case a final acknowledgment turn precedes `idle`, and the grader does not evaluate again.

**Belief: every polled `result` is a verdict.** A client that retrieves the session and reads `outcome_evaluations[].result` can see `pending`, `running` or `evaluating`. Each of these says that the evaluation is still incomplete.

**Belief: sending two `user.define_outcome` events runs both goals in parallel.** A session supports one outcome at a time. Outcomes are chained by sending the next `user.define_outcome` after the earlier outcome's terminal `span.outcome_evaluation_end`. A second outcome is optional: once the final evaluation is done, the session may continue as a conversational session, and it retains the history of the prior outcome.